Access to self-hosted Claude Managed Agents comes by one of two routes. To ask for it, contact your Anthropic account team. If a Claude Console organization that you belong to has access already, sign in to the Claude Console at https://platform.claude.com and switch to that organization, which is the one that carries the access.